**Making an `ant auth login` profile outrank a claude.ai login**

A `user_oauth` profile written by `ant auth login` sits below a working claude.ai login in Claude Code when it is merely the active profile. To move it above that login, name it explicitly in the `ANTHROPIC_PROFILE` environment variable. A named profile takes precedence over a claude.ai login whether its auth mode is `user_oauth` or `oidc_federation`. This has no effect in cloud sessions, Claude Desktop or bare mode, and a Console API key saved through `/login` stays ahead of it.